When a recent feature is missing from the Claude app on an iOS device, the installed version may be out of date. The remedy to try is a manual update of Claude for iOS in the App Store, which brings the app to its newest version. People on Enterprise plans whose organization installed the managed app, Claude for Intune, through Intune are in a different position, because update timing for them is set by their IT team.